**`client_assertion_type` in a Linked billing refresh body**

`client_assertion_type` declares the kind of credential your app presents when it refreshes a customer's tokens under Linked billing (Claude Platform OAuth, beta). Its value is the JWT bearer URN shown below. It travels in the JSON body beside `client_id`, your app's `clid_` ID, and `client_assertion`, the JWT itself. In Anthropic's Python sample, `client_assertion()` reads that JWT from the file named by `CLIENT_ASSERTION_FILE`.

```python
request = {
    "grant_type": "refresh_token",
    "refresh_token": tokens.refresh_token,
    "client_id": CLIENT_ID,
    "client_assertion_type": "urn:ietf:params:oauth:client-assertion-type:jwt-bearer",
    "client_assertion": client_assertion(),
}
```